**Q: Are the August Chartography numbers for Claude Fable 5.1 purely Fable's own answers?**

Nearly, with a few exceptions. In Anthropic's August 2026 runs of this chart-reading benchmark on Claude Managed Agents, under the platform's launch serving settings, Claude Opus 5 sometimes answered in place of Claude Fable 5.1 after a safety stop.

With Fable 5.1 running alone (August 24, 2026), two charts per run were answered by Opus 5 after a safety refusal. With Fable 5.1 advising a low-effort Opus 5 executor (August 30, 2026), 4 of the advisor's 219 replies came from Opus 5, each after a production safety filter stopped the advisor's own reply. The later Claude Opus 5.5 runs had server-side fallback turned off.